**The read-only guarantee in oncall-kit**

The read-only guarantee is a statement, not a question, that the `oncall-setup` skill in Anthropic's oncall-kit has Claude make once during Phase 2 (Interview). The contract is that the on-call agent never changes the state of any monitored system. Its only outputs are messages, log entries, proposed PRs and pages, and there is no allowlist to configure. Teams wanting automated mitigation are outside the kit's scope and should design it separately, on an accountable human identity.